**Which part connects and which part wraps it**

Talking to a Model Context Protocol (MCP) server from Python involves two jobs in Claude Academy's example project for Claude with Google Cloud's Vertex AI. One job is being the real connection to the server, and the MCP Python SDK supplies the piece that does it: the Client Session. The other job is making that session more convenient to work with, which falls to a class written by the developer, called the MCP Client. Both pieces make up the client side, found in `mcp_client.py`.